**Build log walkthrough: a fresh CI image resolves the wrong `anthropic` crate**

A project scaffolding job ran `cargo add anthropic` on a new build image, and code written for Anthropic's Rust SDK for the Claude API did not match the crate that arrived. `Cargo.toml` showed a 0.0.x version.

**What happened.** Two different crates have shared the name. The 0.0.x releases are a community project with a different interface, and the official SDK begins at 0.1.0. Cargo selects 0.0.x when the Rust toolchain, or the `rust-version` declared by the project, is too old.

**Repair.** Bring the toolchain and `rust-version` up to date first. The SDK needs Rust 1.94.1 or later, and the image must also have a C compiler. Then remove the crate and add it again:

```bash
cargo remove anthropic
cargo add anthropic
cargo add tokio --features macros,rt-multi-thread
```

The `tokio` line belongs to the standard install, since the SDK is async only. A project that calls the Admin API needs one more command, `cargo add anthropic --features admin`.

**Test dependencies.** The job's tests use the SDK's mock, `anthropic::transport::mock::MockHttpClient`, which sits behind its own feature:

```bash
cargo add --dev anthropic --features test-util
```

A test creates the mock with `MockHttpClient::new()`, queues a reply with `api.push_message(Message::mock("Hi"))`, and hands `api.client()` to the code it exercises.

**Follow-up.** The official crate is still in beta, so a step such as 0.1 to 0.2 may alter its interface. After an upgrade, the installed source under `~/.cargo/registry/src/` shows what is current: `api.md` for the full method list and `examples/` for whole programs.